**A subagent file that never shows up in Claude Code**

When a markdown agent definition stays invisible even though Claude Code normally picks up such files within a few seconds, the file's contents may be at fault. Two checks cover this cause. First, confirm that the YAML is valid. Second, see if some other agent has already taken the same identifier. The underlying problems are invalid frontmatter and a duplicate `name`.